**Q: Does `inline-tools-2026-09-15` cover the beta header of a server tool that I define mid-conversation? I sent that tool's header once and wanted to drop it.**

It doesn't cover it, so keep sending it. On the Claude Messages API, `inline-tools-2026-09-15` lets a `tool_addition` block in a `role: "system"` message carry a tool's full definition, but dated tool types retain their own beta headers. When the server tool you define by value needs a header of its own, include that header on each subsequent request in the conversation, and not only on the request that introduced the tool. With the Python SDK, that means listing the tool's header in the `betas` argument of `client.beta.messages.create` alongside `inline-tools-2026-09-15`.